**Reviewing a teammate's rollback config for self-hosted Claude Managed Agents. The authorization server's token endpoint appears under `agent_identity.direct.audiences`. Approve or reject?**

Reject it. When you roll back a deployment that uses workload authorization grants (beta), the old release's `agent_identity.direct.audiences` must not contain the token endpoint or the issuer URL of any authorization server. A grant is the short-lived JWT that your server trades at the authorization server for an access token. With either value in that list, an MCP server could offer an agent token at the authorization server as though it were a grant. Check for both values, and repeat the check for each authorization server you use.